The `aws_region=` constructor argument sets the AWS region of `AnthropicBedrock` or `AsyncAnthropicBedrock` directly, and in the `anthropic` Python SDK 1.x it outranks every other source. Lookup goes in this order:

1. `aws_region=`
2. the `AWS_REGION` / `AWS_DEFAULT_REGION` environment variables
3. the region configured for the boto3 session / `aws_profile`

If all three come up empty, construction raises `ValueError`.

```python
client = AnthropicBedrock(aws_region=region)  # used even when AWS_REGION is set
```